The Builder stage at Code with Claude London: Extended, dated 20 May 2026, was devoted to working demos, real code and the techniques behind each. Anthropic framed it on the view that shipping real software no longer requires a CS (computer science) degree or an engineering team. What it does take, Anthropic said, is a problem you understand and the will to solve it.